**`use_bedrock`, `use_vertex`, and `use_foundry`**

These three inputs of the Claude Code GitHub Action select a cloud provider for inference in place of the default Claude API. `use_bedrock: "true"` selects Amazon Bedrock, `use_vertex: "true"` selects Google Cloud's Agent Platform, and `use_foundry: "true"` selects Microsoft Foundry. A single input is enough to name the provider, and it goes in the `with:` block of the `anthropics/claude-code-action` step. The cloud must also be configured to trust the workflow's OpenID Connect (OIDC) token.

```yaml
with:
  use_foundry: "true"
```